**I assumed there's one Claude class that's best for finance and another for science. Which is which?**

That assumption is mistaken. Anthropic says its model classes do not specialize in one type of work, and it does not recommend one class for finance and another for science. Every Claude model is trained to excel in areas like coding, agentic tasks and knowledge work.

According to Anthropic's July 24, 2026 model selection article, the main difference across classes is how hard a problem each can reliably carry, and what that capability costs in price and speed.